**Keeping the conversation out of the artifact**

"Two components: identifying coin values, and adding a mixed set of coins" states the focus of a math check as a fact about the mathematics. Wording like `as you asked`, `by teacher request` or `Confirmed with teacher` lets the conversation show through the finished document, and so does any sign of the verification Claude did before delivery. Neither the student handout nor the teacher guide may include such traces; each should read as if the check simply exists. Anthropic's `k12-check-for-understanding` skill, in the anthropics/k12-teacher-skills repository, sets this standard.